**We changed our triage process. How do I push new wording to the Bundle from a script, and when does it kick in?**

Call `update` with the Bundle's `capp_` ID. A Bundle is Claude Tag's named set of access with optional instructions for Claude. This Python example uses the Claude Tag API, which is in beta for Claude Enterprise organizations only:

```python
import anthropic

client = anthropic.Anthropic()

bundle = client.beta.organization.claude_tag.bundles.update(
    "capp_011CZkZjLP1cWxj5EtMmdgbq",
    instructions="Look for an open issue before you file one.",
)

print(bundle.instructions)
```

The text replaces the existing instructions and must follow the rules for Bundle instructions. Your Enterprise Admin API key needs the `write:claude_tag` scope. The returned object carries the text in `bundle.instructions`.

On timing, only sessions that start after the update receive the new wording. A session that's already running doesn't get it.